**Q: Validate passed on my public plugin repo, so my GitHub setup in the directory portal must be fine, right?**

Not necessarily. In the developer portal for Anthropic's directory (claude.ai/directory/manage), **Validate** runs the directory's validation checks on the plugin, but for a public repository it skips the check that your connected GitHub account can push to that repository. As a result, **Validate** can pass before you've connected GitHub at all. The push-access check happens when you create the submission or submit it, and the action stops there if the portal can't confirm access. Connect a GitHub account with push access in the Claude organization you're submitting from before you reach that point.